# Upgrade log: moving a codebase Q&A tool to a 1M-token model on Amazon Bedrock

**Why we changed models.** Our tool sends whole repositories to Claude on Bedrock's `bedrock-runtime` endpoint, and some exceed 200k tokens. That is the context window for Claude Sonnet 4.5, which we were using, and also for Claude Opus 4.5, Claude Opus 4.1 and Claude Haiku 4.5. Claude 4.6 and later models have a 1M-token window there, so we chose Claude Opus 4.6.

**Which endpoint.** Data residency is flexible for this tool, which is the case global endpoints suit best. They are the recommended option: requests go dynamically to regions with spare capacity, availability and uptime are at their maximum, and no pricing premium applies.

**The Python change.** Adding `global.` to the base model ID selects the global endpoint:

```python
from anthropic import AnthropicBedrock

client = AnthropicBedrock(aws_region="us-west-2")
message = client.messages.create(
    model="global.anthropic.claude-opus-4-6-v1",
    max_tokens=256,
    messages=[{"role": "user", "content": "Hello, world"}],
)
```

We install with `pip install -U "anthropic[bedrock]<2"`. The latest SDK defaults to API version `2026-10-21`, which models numbered 4.6 or lower don't support on Bedrock, so requests can fail with a 400 error.

**A check without the SDK.** To try a newer model from the shell, we put its ID in the URL path and set the version in the body:

```bash
curl https://bedrock-runtime.us-west-2.amazonaws.com/model/global.anthropic.claude-opus-5-6/invoke \
  --aws-sigv4 "aws:amz:us-west-2:bedrock" \
  -u "$AWS_ACCESS_KEY_ID:$AWS_SECRET_ACCESS_KEY" \
  -H "x-amz-security-token: $AWS_SESSION_TOKEN" \
  -H "content-type: application/json" \
  -d '{
    "anthropic_version": "bedrock-2023-05-31",
    "max_tokens": 1024,
    "messages": [{"role": "user", "content": "Hello, world"}]
  }'
```

**Remaining limit.** The larger window leaves Bedrock's 20 MB request payload limit in place, so repositories bundled with large documents or many images still need a size check.